Hannah, a technical writer at a travel booking startup, is documenting what arguments each of her team's custom agent tools accepts. She expected to browse the parameters as nested fields and is unsure where they are.

In the Anthropic Terraform provider's `anthropic_beta_agents` data source, which returns Claude Managed Agents in its `items` list, the parameters are described by `items.tools.custom.input_schema`. This attribute holds the JSON Schema for the custom tool's input parameters. Its type is String, so the whole schema arrives as one text value and has no nested Terraform attributes of its own, unlike the tool's `permission_policy`.

To document a tool, Hannah reads `input_schema` together with the neighboring `name` and `description` strings under `items.tools.custom`. All of them are read-only. The provider is in public beta, and breaking changes may require updates to her configuration.